A dry-cleaning chain's developer saves a garment-lookup tool as `agents/find_order.json`, right next to the agent, and `ant apply` refuses to insert it.

Location is the problem. Files directly in `agents/` are read as agents, and `ant apply` won't insert a file it would also read that way. A subdirectory solves it. Each YAML or JSON file holds one tool or a list of tools, as in `agents/tools/find_order.json`:

```json
{
  "type": "custom",
  "name": "find_order",
  "description": "Look up an order by ticket number",
  "input_schema": {
    "type": "object",
    "properties": {
      "ticket": {"type": "integer", "description": "Ticket number"}
    },
    "required": ["ticket"]
  }
}
```

The agent's frontmatter then lists the glob beside inline entries, and the file contents are inserted at that position:

```yaml
tools:
  - type: agent_toolset_20260401
  - ./tools/*.json
```